Nobody pays for a batched Claude API request that was marked to be charged to a customer's linked Claude organization, because the request is refused. In the Message Batch results, look for a result of `errored` carrying an `invalid_request_error`. This outcome is how Message Batches handle a request that tries to use Linked billing, the beta Claude Platform OAuth feature in which customers cover Claude usage in your product through their own organization.